**Can a Managed Agents web tool domain list include an IP address, `localhost`, or a whole suffix like `gov.uk`?**

None of those pass. In Claude Managed Agents, `allowed_domains` and `blocked_domains` on `web_search` and `web_fetch` reject:

- IP addresses of every kind: IPv4, IPv6, bracketed, or numeric shorthand such as `127.1`. Give the site's domain name.
- Bare top-level domains and registry suffixes, like `com`, `co.uk` and `gov.uk`. Give a full domain such as `example.co.uk`.
- Single-label names such as `intranet`.
- `localhost`, and hosts that end in `.localhost`, `.local`, `.internal`, `.localdomain` or `.invalid`.

The API also refuses any domain with credentials or whitespace in it, and any domain with a label that begins or ends with a hyphen.